The fraud check stands alone among Claude Platform's typical non-promptable offerings in having "limited instructions and output" as its reason. Claude Platform sorts offerings into promptable and non-promptable by what end customers, the users of a developer's product, can do. In a fraud check, the end customer's action is making a purchase, and the result is either "Approved" or "declined". The other typical examples cite fixed output, limited instructions, or limited output instead.